Daniel manages warehouse stock through a connector in Claude. He likes opening its inventory app from the **Artifacts** page, and he wants to tighten the permission on the tool behind it without losing the tile.

The two restrictive settings behave differently for MCP App entry points, the tool marks that place an app on that page. With **Needs approval**, Claude can still list the app. With **Blocked**, the app isn't listed, whether Daniel sets it himself or, on Team and Enterprise plans, his organization does. **Needs approval** is therefore the setting that fits. Claude can then ask for approval before the app's view opens; whether it asks can depend on the tool's permission and on the conversation's permission setting.